Claude's PDF support carries two data handling statuses on Claude Platform, and each comes with its own qualifier. For zero data retention, the feature is eligible, with restrictions applying to Covered Models. For HIPAA readiness, the feature is also eligible, but only when the PDF travels inline in a Messages API request, as it does when the file is base64-encoded into a `document` block. PDFs sent through the Files API, the upload service that lets a request point to a file by `file_id`, are not covered by HIPAA eligibility.